After a new cluster is added to a Claude Enterprise MCP tunnel, the tunnel may hold one more certificate authority (CA) than it did before, out of the two that it can hold. An added Docker Compose host behaves differently: it doesn't run setup, and it uses the first host's server certificate and CA. The extra CA comes from the setup token, since every install of the tunnel stack that uses one adds a CA to the tunnel.